**How to inspect the web tool settings of a Bedrock agent with Terraform**

The `anthropic_beta_bedrock_agent` data source in the Anthropic Terraform provider (public beta) retrieves a Managed Agents agent on Amazon Bedrock. It requires `agent_id`, and it returns the agent's tool configurations in the read-only `tools` list.

```hcl
variable "agent_id" {
  type = string
}

data "anthropic_beta_bedrock_agent" "example" {
  agent_id = var.agent_id
}

output "agent_tools" {
  value = data.anthropic_beta_bedrock_agent.example.tools
}
```

1. Find the search settings at `tools.agent_toolset_20260401.configs.web_search`. Expect five read-only attributes: the boolean `enabled`, the string lists `allowed_domains` and `blocked_domains`, `permission_policy` (the permission policy for tool execution) and `user_location`.
2. Open `user_location`, which gives the approximate user location used to localize search results. Its `country` string is an uppercase two-letter ISO 3166-1 code, and its `timezone` string is an IANA identifier such as "America/Los_Angeles". The remaining two strings are `city`, a city name, and `region`, a region or state name.
3. Move to `tools.agent_toolset_20260401.configs.web_fetch.url_sources.server_tool_results`, which covers the results of the `web_search` and `web_fetch` tools. Its `only` block has a `tools` list naming the tools whose results contribute URLs that may be fetched. That list has at least 1 and at most 128 entries, and no two share a name. An empty `only` list is rejected, so "none" is what allows no tool's results.
4. Check the spelling of each entry's `name` string. A tool name in the `only` list, or in the sibling `except` list, is compared exactly, which means that an uppercase letter does not match its lowercase form.